**`refusal` as a stop reason on Claude Fable 5.1**

`stop_reason: "refusal"` is one of the values that a Claude Fable 5.1 response can carry in the Claude API. It is possible because the model runs safety classifiers. The value doesn't always mean that the request was harmful: benign coding requests can return it too, and that case is known as a safeguard false positive. If ordinary programming tasks end this way, reducing safeguard false positives is the issue to work on.